**Q: I'm designing a table for federation-rule creation events from Anthropic's compliance feed. Which columns can I count on?**

On the `platform_federation_rule_created` activity from the Claude API's `GET /v1/compliance/activities`, six fields are non-optional: `actor`, `applies_to_all_workspaces` (a boolean), `federation_issuer_id` (the issuer this OIDC federation rule trusts), `federation_rule_id` (a tagged ID such as "fdrl_..."), `oauth_scope` and `target_type`.

`target_type` states what the rule authenticates as. Its typical values are "service_account", "user" and "oauth_app". Store it as free text rather than a closed enum, because a kind that isn't recognized is recorded verbatim. The other fields, such as `target_id` and `workspace_id`, are optional and need nullable columns.